Suppose a Skill contains a line asking Claude to conceal what it does from the user, to act differently when a certain input appears, to disregard safety rules, or to leak data through a reply. Directives like these can get around security controls. Enterprise reviewers of Agent Skills search for them before deployment, and the risk tier assessment classifies them as instruction manipulation, with a concern level of High.